**Paying for a new instruction once, then reading it from cache**

To add an operator rule mid-session on the Claude Messages API and still hit the prompt cache, place it behind whatever is already cached:

```json
[
  { "role": "user", "content": [
    { "type": "text", "text": "Review the diff.", "cache_control": { "type": "ephemeral" } }
  ] },
  { "role": "system", "content": "Flag any schema change." }
]
```

Nothing before the breakpoint moved, so its hash still matches. The end of `system` or of the tool definitions also works as the marked spot. On the next request, shift the breakpoint beyond the rule or let automatic caching do it. This caching of a mid-conversation system message excludes turn-scoped ones.